Checking a `scan_unavailable` result repeatedly in the Claude Plugins API should end at a limit that you set, such as 1 hour. The reason means that the content scan could not run or that its result is unavailable at the moment. At the limit, get a new scan only if no version of the plugin has ever had a `pass` or `warn` scan. If some version has had one, try again later.